**Bedrock question: which Claude models could I enable myself from the console when Claude in Amazon Bedrock opened up, and was it limited to one region?**

Two models were self-serve: Claude Opus 4.7 and Claude Haiku 4.5. On April 16, 2026, Claude in Amazon Bedrock became open to all Amazon Bedrock customers, and both models were available from the Bedrock console through the Messages API endpoint at `/anthropic/v1/messages`. Coverage was much wider than one region. The release spanned 27 AWS regions and offered both global and regional endpoints. Those figures describe the April 16, 2026 opening.